**Q: We want to build our own UI on top of Anthropic's commerce agents. How do the example frontends split shared code from app-specific code, and where would ours fit?**

In the anthropics/commerce-agents examples, the `web-shared` npm package holds the session, streaming and rendering plumbing once, and each web app keeps its own components. An app's `components/generative/` folder has one entry per presentation tool, typed by that app's `lib/types.ts`.

The payload schemas for those presentation tools are defined in `shopping_agent/tools/presentation.py` and `merchant_agent/tools/presentation.py`. The four verticals' frontends (retail, travel, telecom, entertainment) are therefore four builds of the same schemas. Your own frontend fits the same pattern: the repository describes a deployment's frontend as a fifth build of those payload schemas.